A URL such as `https://acme.okta.com/oauth2/aus1a2b3c4d5e6f7g8h9` combines an Okta domain, the `/oauth2/` segment and an authorization server ID. That shape, `https://<your-domain>.okta.com/oauth2/<auth-server-id>`, is the issuer URL of an Okta authorization server, used when federating an Okta workload to the Claude API through Workload Identity Federation. Teams that rely on the default server built into Okta end the URL with `/oauth2/default`.